A procurement team is checking supplier contracts for automatic renewal clauses before budgeting season. One overlooked clause could lock them into another year of fees, and their developer wants more than a single read of each document.

Their agent uses dynamic workflows in Claude Managed Agents (beta): it writes a workflow from its prompt and starts a run of many agents. When a miss is costly, meaning the user stresses accuracy or completeness, or the job is a review, an audit or research, the system prompt can ask the run for a second look:

```text
In a run, use one agent per contract. Then have a second agent review every contract, not only the flagged ones, and look for what the first one missed. Anything that fails review is redone and reviewed again.
```

The review covers all contracts, including those the first agent passed. It costs about one more agent per item.